A mobile developer joins an incident thread and sees @Claude asking for an export from a tool it can't open. He wonders whose login Claude uses for the tools it can open, and whether it will keep repeating the request.

With the `claude-tag-oncall` plugin in `anthropics/claude-tag-plugins`, Claude's tool access comes from agent connectors. These are admin-configured credentials that Claude itself holds and uses directly. A workspace admin sets them up once under Claude's own identity, so they work in every channel and every session.

When no agent connector reaches the data it needs, the plugin has Claude ask the people in the thread for a paste, an export, or a link pinned to the time window under investigation. It asks once per audience. The developer can answer with any of those three forms.